On a monitoring dashboard for a translation pipeline, each job that keeps running behind the scenes shows a model name. The engineer who built it needs to know which moment that name describes, because a job's model is sometimes swapped.

For background subagents in the Claude Agent SDK for Python, the built-in `Agent` tool returns output with `status` set to `"async_launched"`. On this variant, `resolvedModel` names the model in use when the agent moved to the background, so a swap that happened before backgrounding is reflected there. This behavior requires Claude Code v2.1.212 or later. The same key means something different on the `"completed"` variant, where it names the model the subagent started on.

```python
def background_label(result: dict) -> None:
    if result["status"] == "async_launched":
        print(result["agentId"], result.get("resolvedModel"))
```